Betty Woods of Miro, Scaled Success Lead for Global Programs, used to spend her Friday mornings updating a project-tracking Miro table line by line. She told Anthropic that this manual process took over 90 minutes and left her "acting as a historian." Claude Cowork now handles the documentation in about 10 minutes, she said. Woods puts the saved time into drafting briefs for a project's next phase, identifying key wins and proactively solving blockers.